Few-shot examples copied and pasted from the golden set, an eval's collection of expected answers, are an especially frequent way for an answer to end up in front of the model under test. The answer or a close paraphrase can also sit in the prompt, the system message, a tool description or a file readable by the agent. Searching all of these places is the label leakage check in Phase 1 of Anthropic's eval-audit-and-sweep skill.